No item in a math check may be designed until all Learning Commons Knowledge Graph calls have run, and the raw output of those calls stays out of the chat. These ordering and display rules hold when the Knowledge Graph connector is connected, in which case making the calls is not optional. They come from k12-check-for-understanding, the formative-check skill in Anthropic's GitHub repository anthropics/k12-teacher-skills.